**A background timer that survives errors and idle time**

If a mod's periodic job in Claude Code throws an error, look for it in the debug log, and expect the job to try again one interval later. The job also keeps going in the gaps between turns, and its running never starts a turn by itself. That behavior comes from the callback being detached from every event, which is how callbacks passed to `$.clock.every` are run.